**Q: What does the claude-docs plugin actually hook Claude up to?**

It connects Claude to Claude Docs. The claude-docs plugin lives in Anthropic's GitHub repository anthropics/claude-tag-plugins, a collection of plugins for @claude that connect the agent to common SaaS services. In that repository each service is its own plugin, so a workspace can connect exactly the services it uses, and claude-docs is the one for Claude Docs. Other plugins in the same repository cover different services, such as Asana, Confluence and Google Drive. The claude-docs README links to a getting-started article for Claude Docs at https://support.claude.com/en/articles/16923645-get-started-with-claude-docs.